**Who gets asked about their work at launch**

An empty data folder, meaning nothing from earlier use for that account on the device, is what marks a user as new in Claude Desktop 20.3155.0 or later on third-party platforms (3P). People who merely update the app aren't new. Nor does the app ask on a Windows virtual desktop it recognizes as resetting at sign-out. Otherwise, a new user is asked what kind of work they do ahead of the home screen, and product analytics, while on, can include the reply. This is the app's first-start question.